**Q: I assumed the Brand Voice plugin ignores Slack because it's just informal chatter. Is that right?**

No. The discover-brand skill of Brand Voice, Tribe AI's plugin for Claude Cowork, does search Slack. It treats Slack as a conversational source, and in source triage, the skill's ranking of the material it finds into tiers, Slack falls in the CONVERSATIONAL tier. The skill gives a specific reason to look there anyway: recent Slack messages may reveal brand changes that have not yet been formally documented. Those messages can therefore show a shift that the official brand documents don't yet reflect.